Kwame has just joined a youth sports charity as its communications coordinator. He inherited the charity's brand materials in Canva and cannot tell which logos are approved, what each color is meant for, or which pieces he is supposed to reuse.

What he inherited is a Canva Brand Kit, and the Canva Design Skills - Automations.app plugin in the Claude marketplace has a skill for examining one. It is called canva-brand-kit-review. The listing from Automations.app says it will "Review a Canva Brand Kit and map approved logos, color roles, typography and reusable assets." Three of those items answer Kwame's questions directly: approved logos, color roles (the purpose each color serves) and reusable assets. The fourth, typography, covers the type. He adds the plugin to Claude from its marketplace page using Add to Claude.